**Preventing sync signals during a Claude IdP migration**

No sync signals should leave the old identity provider (IdP) while a Claude or Claude Console organization is being moved to a new one. To ensure that, the administrator goes to the current IdP itself and stops its Create/Update events. This action is called disabling SCIM pushes. It opens the migration procedure, and it is needed only where SCIM provisioning (automatic user management from the IdP) is in use.